An MCP (Model Context Protocol) client that keeps polling `tasks/get` while the user is still filling in an elicitation form will get the same request back, even though it has already seen it. This is expected under SEP-2663 (Tasks Extension, created 2026-04-27, a Final record of the design as accepted), and the advice is to deduplicate by key for the sake of the user experience. The repetition happens because the field involved lists every server-to-client request outstanding for the task at that moment; the field is `inputRequests`.